**Q: One of our Claude Code agent proxy destinations vanished, and I assumed that means an admin deleted it by hand. Is that always the case?**

No, there are three possible causes, and the Compliance API's `ccr_agent_proxy_destination_deleted` activity tells them apart.

- `deleted_with_profile` is true: the destination went away because its whole profile was deleted. `profile_id` names that profile.
- `cascade_trigger_credential_id` is set: a cascading DeleteAgentProxyCredential removed the credential that served as the destination's client TLS credential, and the destination was deleted as a result.
- Both are unset: the deletion came from a direct DeleteAgentProxyDestination call.

At most one of the two fields is set on any activity, so the causes never overlap. Only the third case means the destination itself was the target of the delete call.